Kwame groups his consultancy's Claude API keys by the Workspace they belong to. He wrote a special branch for keys in the organization's default Workspace, assuming they would arrive without a usable ID.

That branch is unnecessary for the `scope` field of the Claude API's `APIKey` object, the key record that the Disable API Key endpoint returns. `scope` says where a key belongs. When the key belongs to one Workspace, it looks like this:

```json
{"type": "workspace", "workspace_id": "wrkspc_01AbCdEfGhJkLmNpQrStUvWx"}
```

The `workspace_id` is the Workspace's real ID, and that holds for the organization's default Workspace as well. Kwame can group on `workspace_id` whenever `scope.type` is `"workspace"`. Keys without a Workspace have the scope type `"organization"` and need their own group.